**Q: My Claude Managed Agents agent doesn't set any geography. I assumed a session locks in the workspace's default region when it starts. Right?**

That assumption is wrong. When an agent omits `inference_geo` from its `model` config, every model request resolves to the workspace's `default_inference_geo` at the moment that request is served. The default is not captured at session start, so if someone changes it later, the change reaches sessions that are already running.

To stop depending on the default, set `inference_geo` to `"us"` or `"global"` on the agent, for example `model={"id": "claude-sonnet-5-5", "inference_geo": "us"}`. The pin is then fixed on the agent. The field works under the `managed-agents-2026-04-01` beta header.